How does a team get its connector reviewed when the Claude Console won't accept the submission? A developer at a board-game club management app faces this. She wants club organizers to be offered an account when they add the connector in Claude, and she has learned that a data setting on her Console organization blocks the submission.

The route is Anthropic support. The feature she wants is sign-up from your connector, part of the Sign in with Claude beta, where a dialog box offers **Continue with Claude** and stays off for a listing until Anthropic is asked to turn it on. When a Console organization has a data setting such as zero data retention, HIPAA readiness, or a customer-managed encryption key, connectors can't be submitted in the Console. She contacts Anthropic support in place of that submission. Endpoints, parameters, and behavior can change during the beta.